Get Chat Project Usage, an endpoint of the Claude Enterprise Analytics API, had a fix scheduled for November 24, 2026. Before it, the endpoint left out some messages in project chats, such as those sent after a chat moves into a Cowork cloud session (a sandbox where Claude runs code). With the fix, most of those messages count. `message_count`, `distinct_conversation_count`, and `distinct_user_count` can be higher, and more projects can appear. The fix applies to data for November 20, 2026 (UTC) and later, without recounting earlier days.